With a Google Cloud project, a workspace ID, and gcloud available, a developer can fetch a memory (a text document in a Claude memory store) by placing the project and workspace in the URL ahead of `/invoke/v1/memory_stores/...`:

```bash
curl https://claude.googleapis.com/v1/projects/$ANTHROPIC_GOOGLE_CLOUD_PROJECT/locations/global/workspaces/$ANTHROPIC_GOOGLE_CLOUD_WORKSPACE_ID/invoke/v1/memory_stores/$MEMORY_STORE_ID/memories/$MEMORY_ID \
    -H 'anthropic-version: 2026-10-21' \
    -H 'anthropic-beta: agent-memory-2026-07-22' \
    -H "Authorization: Bearer $(gcloud auth application-default print-access-token)"
```

Authorization comes from `gcloud auth application-default print-access-token`. The command is the Google Cloud (Anthropic managed) version of the beta Retrieve a Memory endpoint.